`vault_ids` is an optional array on Claude Managed Agents session creation that takes vault IDs, which carry the prefix `vlt_`. A vault supplies credentials to the session in two forms: MCP credentials with auto-refresh, and `environment_variable` secrets that are substituted at egress. The field is create-only, and a session update request that sets `vault_ids` is rejected, so the IDs belong in the create request.